**One big store or several small ones?**

Putting every user's preferences, all domain knowledge and all project context in the same place means they share one allowance of 10,000 memories, after which writes of new memories fail. Claude Managed Agents gives each memory store (beta) its own allowance, so dividing the material lowers the risk of filling any single store. The practice is to use focused stores: a store per user, another for shared domain knowledge, and another for project-specific context.